Flowcharts, mind maps, Kanban boards, tables, stacks and connections each have a matching tool in one Claude marketplace plugin. The tool names, in the same order, are `createFlowchart`, `createMindmap`, `createKanban`, `createTable`, `createStack` and `createConnection`. Alongside them sit `applyTextStyle` and `batchUpdateData`. These tools belong to Vani by Zoho, the plugin whose listing describes creating diagrams and visualizing workflows in Vani from a chat with Claude.